**Why doesn't running the agent's tools on my own machines change the HIPAA answer for Claude Managed Agents? That seems like the whole point.**

Because the HIPAA status is set for the whole product, not for the place where tools execute. Claude Managed Agents is not eligible for HIPAA, and that applies to all of its sub-features, self-hosted sandboxes among them.

What a self-hosted sandbox (in beta) changes is the location of tool execution: it leaves Anthropic-managed cloud sandboxes and lands on infrastructure you control. Anthropic keeps running the agent itself, and the inputs and outputs of tools still flow back to Managed Agents. So the execution location is yours to choose, while the "not eligible for HIPAA" status is the same either way.